**A glob-like `allowOnly` string skipped on Linux**

A string in `allowOnly` that contains glob characters is skipped on Linux when it does not also name a path by the existence rule that applies to such entries. The function doing the skipping treats each path it receives as a name, the way bubblewrap does. That function is `wrapCommandWithSandboxLinux()` in Anthropic Sandbox Runtime (srt). Two other srt functions, `getDefaultWritePaths()` and `expandWindowsFsPaths()`, instead accept the lists exactly as they were configured.